A nightly job that syncs Claude's tools across Slack should skip two cases. One is a channel or workspace whose attachments the job has no power to alter, and the other is a Bundle (a named set of access for Claude) that the job can neither attach nor detach. Both cases trace back to a Claude Tag on-call setup: it manages the channel or workspace in the first case, and the Bundle belongs to it in the second. These limits are part of the Claude Tag API, a beta for Claude Enterprise organizations only.